The AI Companion API reference in the Zoom plugin, from Anthropic's knowledge-work-plugins repository, includes a note about scopes, the named permissions that an API operation requires. It says that scope names are defined per operation and frequently use granular scope names. For that reason it tells developers to check the Zoom API Hub operation page for the exact scopes before implementation.